**Q: My startup check first fetches the model list, then fetches one model by ID. Which permissions do those two calls use, and will they work whatever role the deployment has?**

Two IAM permissions are involved on Claude Models on Google Cloud (Anthropic managed). The list call, `GET /v1/models`, is authorized by `models.list`. The lookup by ID, `GET /v1/models/{model_id}`, is authorized by `models.get`. Any of the three predefined roles will do, since `roles/claude.admin`, `roles/claude.user`, and `roles/claude.viewer` all hold both. A passing check therefore says nothing about whether the deployment can send prompts: `roles/claude.viewer` gets through both model calls but lacks `messages.create`, the permission for `POST /v1/messages`.